A spend limit scope object identifies its target through a field that depends on `type`. Type `user` carries `user_id`, `seat_tier` carries `seat_tier`, `rbac_group` carries `rbac_group_id`, `organization_service` carries `service`, and `workspace`, one workspace of a Claude Console organization, carries `workspace_id`. Types `organization` and `usage_tier` complete the seven.

```json
{"type": "user", "user_id": "user_01WxYzAbCdEfGhJkMnPqRsTu"}
```

Objects of these types fill both `scope` and `source` in the Claude API's List Effective Spend Limits, an endpoint restricted to Claude Enterprise organizations.